**Q: I turned on vim mode in Claude Code to learn it, pressed `Esc`, and now I can't type. How do I get back to entering text?**

`Esc` put you in NORMAL mode, where keys act as commands. In Claude Code's vim editor mode, choose a key according to where you want to type:

| Key | Result |
| :- | :- |
| `i` | Insert before the cursor |
| `a` | Insert after the cursor |
| `I` | Insert at the beginning of the line |
| `A` | Insert at the end of the line |
| `o` | Open a line below |
| `O` | Open a line above |

Two more keys leave NORMAL mode in order to select text: `v` starts a character-wise visual selection, and `V` starts a line-wise one. `Esc` brings you back to NORMAL from either INSERT or VISUAL.